**A stack trace from my desktop tool mentions `/home/me/project/...`. Will Claude see that, and how do I stop it?**

Claude will see it. For the beta computer toolset in the Claude Python and TypeScript SDKs, local paths aren't hidden in a tool's error text, and they aren't hidden in the text a tool returns either. Claude reads both, cut at 4,096 characters.

To control the message, catch exceptions inside your tool methods and raise `ToolError` with your own text (throw it in TypeScript). A line like "The click could not be performed" reports the failure and leaves your directory layout out. Review successful return values as well, since a path there reaches Claude in the same way.